Going "from project planning to hiring without leaving the conversation" is the benefit one Claude marketplace listing claims for its home services plugin. Users look through recommendations inside Claude and then connect with the professional who suits the job, which the listing says makes that path easier. The plugin described in these terms is Thumbtack.